Reliability, accuracy, safety and quality are the measures Netomi cares about most, according to its Founder and CEO, Puneet Mehta. He explained that Cortex, the ADX Studio interface where brand teams describe business objectives in natural language, requires sophisticated reasoning, and he gave that as Netomi's reason for choosing Claude. Netomi tested five frontier models in Cortex, and by Mehta's account the one that finished ahead on those four measures was Claude Fable 5.2.